The `admin_api_key_updated` activity in the Claude Compliance API feed (`GET /v1/compliance/activities`) records that an admin API key was renamed, activated or deactivated. `admin_api_key_id` gives the tagged ID of the affected key. The optional `updates` array lists the field-level changes. Every entry has a `type` of `"name"`, `"status"` or `"unspecified"`, a `previous_value` string with the value immediately before the change, and a `current_value` string with the value immediately after it. An entry for a rename looks like this:

```json
{
  "type": "name",
  "previous_value": "ops-key",
  "current_value": "ops-key-2"
}
```